**A scheduled job that went quiet after GitHub disconnected**

Oluwaseun owns a routine in Claude Code on the web that triages new issues each morning. His GitHub connection dropped over a weekend, and he expected to find the routine switched off, as had happened once before.

It was still on. In Claude Code 2.1.274 (September 17, 2026), routines began to skip a run and retry for up to 72 hours when the owner's GitHub connection is missing. Earlier, the first failed check switched the routine off. Oluwaseun should restore the connection within that window, because the retries are limited to 72 hours.

A paused subscription works differently. The same release reworded a routine's on-hold notice for that case: it stopped promising an automatic resume and began telling the user to turn the routine back on. If Oluwaseun pauses his subscription, re-enabling the routine is his own step.